**Requirements for the Claude Code `--cloud` flag**

The `--cloud` flag, which starts a Claude Code cloud session or sends a message to an existing one, requires a claude.ai account. Your organization's `allow_remote_sessions` policy must also be enabled. The flag isn't available when Claude Code is configured for Amazon Bedrock, Google Cloud's Agent Platform, or another third-party provider. An LLM gateway configured only through `ANTHROPIC_BASE_URL` doesn't count as a third-party provider for this check, but you still need to sign in with `claude auth login`.